Deciding which Zoom architecture suits an integration means choosing among REST API, Webhooks, WebSockets, Meeting SDK, Video SDK, Zoom Apps SDK, Zoom MCP, Phone and Contact Center, or combining several in a hybrid approach. The partner-built Zoom plugin for Claude, published in the anthropics/knowledge-work-plugins repository on GitHub, has a skill for that decision, named choose-zoom-approach. The frontmatter of that skill contains the line `user-invocable: false`.